**I'm writing the onboarding guide for our Ruby team. Should new developers put their key in `Anthropic::Client.new(api_key: ...)` or do something else?**

Tell them to leave the argument out. For local development, the preferred pattern lets the Anthropic Ruby client resolve credentials from the environment: `ANTHROPIC_API_KEY`, `ANTHROPIC_AUTH_TOKEN`, or an `ant auth login` profile. No key gets hardcoded that way.

```ruby
# Preferred for local development
client = Anthropic::Client.new

# Only when one specific key must be injected
client = Anthropic::Client.new(api_key: "your-api-key")
```

The `api_key:` keyword is reserved for the second case, where the code must inject one particular key. If the guide recommends `ant auth login`, add that the client never renews that sign-in through at least version 2.22.0 of the `anthropic` gem.